Claude Code can suggest a plugin when a project matches the `relevance` signals that a marketplace owner attached to the plugin's entry. Those suggestions show up only after the marketplace is registered on the user's machine and the administrator's managed settings do two things. The policy declares the marketplace's source, through an `extraKnownMarketplaces` entry or an entry in the marketplace allowlist, and that same policy names the marketplace in `pluginSuggestionMarketplaces`. For the official marketplace, the name alone is sufficient.